The Gmail inbox traps guide in Anthropic's Small Business plugin sets this rule: "Authentication material never leaves the inbox." It covers one-time passwords, verification and security codes, password-reset links, magic sign-in links, API keys and tokens, and multi-factor prompts. The guide's reason is that digests, morning briefs and triage summaries quote subjects and snippets, so any of them could carry a code into a chat transcript, a saved file or a Slack channel that other people can read, inviting an account takeover.